**Where "Read only" has no effect in Claude Desktop**

The "Read only" mark, which Enterprise plan owners apply to an allowed workspace folder in Organization settings > Capabilities (beta), normally keeps Claude's file tools from changing files in that folder. It has two exceptions tied to location. Claude Desktop ignores the mark on any folder that holds Claude Desktop's own data, such as a home folder. The mark also doesn't apply over SSH to Windows. The control requires Claude Desktop 4.29.0 or later and covers Claude's file tools only.